**Why would triage score severity again? Wouldn't reusing the finder's ratings save effort?**

Reuse is avoided on purpose. The Claude Cookbook vulnerability detection agent, built with the Python Claude Agent SDK, splits its work into separate `query()` calls: a find step that hunts memory-safety bugs and a triage step that filters the results. Triage deliberately does not inherit the find agent's severity scores, because re-deriving severity independently is a cheap way to catch overconfidence.

The triage call starts fresh, re-reads the code, and verifies each finding against the actual lines. It then bases severity on reachability across the trust boundaries in the threat model, for example the boundary between an attacker-authored file and the parser that reads it.